**Q: Let me check my understanding. If I use the beta browser use or computer use classes in Anthropic's Python or TypeScript SDK, I don't write the tool loop myself, and the SDK invokes my approval function for me. Correct?**

That is correct. Anthropic's Claude changelog entry of October 7, 2026 puts it this way: "You write only the part that's specific to your setup." The SDK does three jobs. It runs the tool loop, it applies the URL and file policies you set for the browser, and it calls your approval callback, a function you supply. The policies and the callback still come from you, while applying the policies and calling the callback fall to the SDK. The classes were announced as a beta feature in both languages.